`ENABLE_PROMPT_CACHING_1H` is an environment variable added in Claude Code 2.1.108. It opts a user into a 1-hour prompt cache TTL (time to live, meaning how long a cached prompt stays usable) and works on API key, Bedrock, Vertex and Foundry. The same release added `FORCE_PROMPT_CACHING_5M`, which forces a 5-minute TTL. The Bedrock-named variable `ENABLE_PROMPT_CACHING_1H_BEDROCK` was marked deprecated in that version, though Claude Code still honors it.